On her first day trying browser automation, Amara, a data journalist, installs the extension, runs `claude --chrome`, and finds that Claude Code doesn't see her browser. Chrome has been open since the morning with thirty research tabs.

The long-running browser is a likely cause. The first time someone enables Chrome integration in Claude Code, it installs a native messaging host configuration file named `com.anthropic.claude_code_browser_extension.json`. Chrome reads that file on startup, so a browser launched before the install still has to pick up the new configuration.

Amara's fix is to restart Chrome. That is the step to take whenever the Claude in Chrome extension isn't detected on the very first attempt. Should detection still fail, she can run `/chrome` in Claude Code, select "Reconnect extension", and verify that the host configuration file exists in Chrome's `NativeMessagingHosts` location.